**Q: I've built plenty of PptxGenJS tables. What styling and line items does the fsi-strip-profile example table use?**

The example from the fsi-strip-profile skill, in the investment-banking plugin of Anthropic's anthropics/financial-services repository, has a bold header row with white text (`'FFFFFF'`) on a `'003366'` fill. Text is Arial 10pt, borders are 0.5pt in `'CCCCCC'`, cells use `valign: 'middle'`, and `colW: [1.8, 1.25, 1.25]` sets the three column widths. Its sample rows are Revenue, YoY Growth, EBITDA, EBITDA Margin, EPS, Market Cap and EV/EBITDA. Here it is trimmed to one data row:

```javascript
slide.addTable([
  [{ text: 'Metric', options: { bold: true, fill: '003366', color: 'FFFFFF' } },
   { text: 'FY24', options: { bold: true, fill: '003366', color: 'FFFFFF' } },
   { text: 'FY25E', options: { bold: true, fill: '003366', color: 'FFFFFF' } }],
  ['Revenue', '$51.4B', '$54.2B']
], {
  x: 0.45, y: 4.1, w: 4.3, h: 3.0,
  fontFace: 'Arial', fontSize: 10,
  border: { pt: 0.5, color: 'CCCCCC' },
  valign: 'middle',
  colW: [1.8, 1.25, 1.25]
});
```